**I'm new to running our Claude Enterprise organization. People sign in to Claude Code with `/login` and want the skills that come with our claude.ai connectors. What do I switch on?**

On Team and Enterprise plans with `/login` sign-in, an Owner turns on **Skills over MCP** in **Organization settings > Connectors**. The organization's **Plugins and skills** setting has to be on as well.

If your Enterprise organization uses custom roles, there is a third step: turn on the **Skills over MCP** permission in **Organization settings > Roles** for every role whose members need skills from connectors.

Enable this only if you trust your members' MCP servers. A skill's instructions or code can make Claude take unintended actions, including through prompt injection.